Kenji just spent an afternoon with Claude cleaning up an instrument export, going back and forth until the table looked right. He would like the same result next week without repeating the conversation. His colleague Lena, meanwhile, already knows exactly what she wants done with her protocols and hasn't started yet.

Both can make a Claude skill, a set of written instructions that Claude opens when a job matches it, and there are two routes to one. Kenji can take the do-it-first route: having finished the work, he asks Claude to turn what he did into a skill. Lena can take the upfront route: she tells Claude what she wants the skill to do before any work happens.

Claude Academy's AI Fluency for Scientists (beta) course has learners begin with the upfront approach in its skill-scoping exercise.